# How to scrape Claude Code self-hosted runners and orchestrators with one PodMonitor

These steps apply to Claude Code self-hosted environments, a public beta on Team and Enterprise plans, running on Kubernetes with the Prometheus Operator. The runner executes cloud sessions, and the optional orchestrator starts runners as sessions queue.

**1. Find the port.** Both processes serve `/metrics` on their `--health-port`, which defaults to 8080. On the orchestrator, this is the port that also serves `/healthz`.

**2. Label the pods and name the port.** The monitor selects on `app.kubernetes.io/part-of: claude-code-self-hosted-runner` and scrapes the port named `health`. Orchestrator pods and on-demand runner Jobs are picked up only if you give them that label and a `containerPort` named `health`.

**3. Apply the monitor**, after changing the namespaces to match your deployment:

```yaml
apiVersion: monitoring.coreos.com/v1
kind: PodMonitor
metadata:
  name: claude-code-self-hosted-runner
  namespace: monitoring
spec:
  namespaceSelector:
    matchNames:
      - claude-runners
  selector:
    matchExpressions:
      - key: app.kubernetes.io/part-of
        operator: In
        values: [claude-code-self-hosted-runner]
  podMetricsEndpoints:
    - port: health
      path: /metrics
      interval: 30s
```

**4. Confirm that the orchestrator is scraped.** Its series share the prefix `claude_code_self_hosted_orchestrator_`. Query `claude_code_self_hosted_orchestrator_info`, which is always `1` and is labeled with `version`, `pool_id`, `orchestrator_uuid`, and `hostname`.

**5. Account for series that are missing by design.** Two series describe the SCM connector, which proxies HTTP requests to your configured SCM host, and neither appears unless `--scm-connector-host` is set. With the flag set, `claude_code_self_hosted_orchestrator_scm_connector_connected` reads `1` while the connector's WebSocket is open and `0` while it dials or backs off. `claude_code_self_hosted_orchestrator_scm_connector_requests_forwarded_total` counts the requests proxied since process start. An empty result for these two on an orchestrator without that flag doesn't point to a broken scrape.